**Years ago someone named our custom tool `ant__fetch_invoice`. How much trouble does that prefix cause in Managed Agents?**

It blocks the agent in two places. In Claude Managed Agents (beta), an agent with a custom tool named `ant__...` accepts only an update that sends `tools` containing no `ant__` name. If you plan to turn on dynamic workflows, which let the agent write and start multi-agent runs, rename or remove the tool in that same `agents.update()`. Renaming it to `fetch_invoice` is enough.

The second block is at session creation. A new session whose agent has such a tool, after any overrides are applied, is refused with a 400. Sessions that already exist keep going, so the problem can stay hidden until the next time you create one.